Halfway through long debate-practice sessions, a coaching app stops seeing cache reads for its repeated prompt. Its Go developer started saving each request to disk and comparing the files by hand, turn against turn.

Cache diagnostics in the Claude Go SDK are built for turn-to-turn troubleshooting of prompt caching. Each request carries a `Diagnostics` value whose `PreviousMessageID` points at the response from the turn before. It is sent on every turn, not only on the suspicious one, so the app keeps the latest response and passes along its ID:

```go
// every turn after the first
Diagnostics: anthropic.DiagnosticsParam{PreviousMessageID: anthropic.String(previous.ID)},
```

In this line, `previous` is the prior turn's response. The opening turn has no such response and uses `PreviousMessageID: param.Null[string]()` from the SDK's `.../v2/packages/param` package, because an empty `anthropic.DiagnosticsParam{}` sends nothing.